**Exporting hundreds of jobs without missing any**

A data engineer named Ingrid writes a nightly export of all the agent jobs at a retail chain. There are several hundred, and her first version guesses at page numbers and has no reliable way to know when to stop.

The Claude API's Managed Agents beta uses cursors for this. A response from `GET /v1/deployments` has two fields: `data`, an array of `BetaManagedAgentsDeployment` objects, and `next_page`, an opaque cursor pointing to the next page. Opaque means Ingrid passes it back unchanged, as the `page` query parameter:

```bash
curl -G https://api.anthropic.com/v1/deployments \
    --data-urlencode 'page=page_MjAyNS0wNS0xNFQwMDowMDowMFo=' \
    -H 'anthropic-version: 2026-10-21' \
    -H 'anthropic-beta: managed-agents-2026-04-01' \
    -H "Authorization: Bearer $ANTHROPIC_API_KEY"
```

Her loop collects `data` from each response and ends when `next_page` is null, which signals that no more results remain.